**Does the wildcard let any broker erase review files?**

Setting up a Claude-based reading-list assistant, a public library's developer notices that the review role trusts callers matching `anthropic-review-broker-*` and concludes that any of them could start a deleting session.

A further statement says otherwise. In the CloudFormation template for a customer-held Amazon S3 bucket under Enterprise Frontier Safeguards (EFS) on Claude Platform, the review role's trust policy includes this Deny:

```yaml
- Sid: OnlyNamedRolesMayRemove
  Effect: Deny
  Principal: {"AWS": "*"}
  Action: sts:AssumeRole
  Condition:
    ArnNotEquals:
      aws:PrincipalArn: ["arn:aws:iam::804820989669:role/anthropic-review-broker-cases", "arn:aws:iam::804820989669:role/anthropic-review-broker-aws"]
    StringEquals:
      sts:SourceIdentity: anthropic-efs-review-removal
```

A source identity names a session's job, and `anthropic-efs-review-removal` is the only one on this role that can delete. Just two roles in AWS account `804820989669` can assume the role with it: `anthropic-review-broker-cases` and `anthropic-review-broker-aws`.